After working on its own for 6 hours with nothing from the user side, a Managed Agents session on Claude Platform on AWS (Anthropic-operated access to the Claude Developer Platform through AWS) has used up its longest permitted autonomous stretch and requires reauthentication. A developer who wants the same session to carry on has a simple remedy: send it a user-role event. Which one is sent makes no difference, as every user-role event qualifies.